**Why did my batch code survive the 1.x upgrade when my regular calls crashed?**

Both set `top_p`. After installing `anthropic` 1.x for Python, `messages.create()` raised `TypeError` and `messages.batches.create()` carried on.

**Answer:** Batch requests hold their arguments in a per-request `params` dict. In 1.x, `temperature`, `top_p` and `top_k` left the TypedDict that describes `params`, so a type checker flags the keys, but the SDK still forwards them at runtime without raising. The API and model then decide whether to accept them. Keep the key only if the request depends on the setting, pins an accepting model and sends API version `2023-06-01`. In that case it stays in `params`, with no `extra_body` involved:

```python
params = {
    "model": "claude-sonnet-4-6",
    "max_tokens": 256,
    "messages": [{"role": "user", "content": "Why is the sky blue?"}],
    "temperature": 0.2,
}
```

Otherwise, remove the key.